**Q: I assumed that once clinical-note-extract finds the quote in the note, the field counts as reliable. Correct? And is adding my own check type a big job?**

A verified quote is only part of it. The clinical-note-extract skill in anthropics/healthcare treats a field as trustworthy when `span_verified` holds, meaning the cited text appears verbatim in the note, and the field's check, if it has one, also passed. A field with no check needs only the verified span. Adding a check type is contained: a new check kind means a new branch in the validation step, which dispatches on `check.kind`, and nothing upstream of validation changes.